**Layout of the document-critique template**

The document-critique template, part of the playground plugin in Anthropic's claude-plugins-official repository, lays out a document-review page in three areas. On the left is the document content, with line numbers and suggestion highlighting. On the right is the suggestions panel, a filterable list offering Approve, Reject and Comment. Along the bottom runs the prompt output area, which holds approved and commented items and has a Copy Prompt button.